A Zoom app sometimes has to ask for authorization again: a guest mode user needs to upgrade their authorization, or a user needs to grant additional permissions. The partner-built Zoom plugin (anthropics/knowledge-work-plugins) covers this case in the "In-Client OAuth with PKCE" example of its `zoom-apps-sdk` skill. That example begins the initial authorization with `zoomSdk.authorize({ codeChallenge, state })`, passing values fetched from the backend, but for re-authorization it turns to a different Zoom Apps SDK method, `promptAuthorize`.

```javascript
import zoomSdk from '@zoom/appssdk';

await zoomSdk.promptAuthorize();
```